Joining a meeting as host through the Zoom Meeting SDK requires either the host key or being the owner of the meeting. The signature for such a join, a JWT (JSON Web Token), carries the value 1, which stands for Host. An attendee's signature carries 0 instead, which stands for Participant. In both cases the number goes in the payload claim called `role`, as the Meeting SDK authorization reference in the Zoom plugin lays out.